A product manager at a corporate training firm is comparing two ways of putting Zoom calls into the company's portal. Some sessions have a handful of learners and others have a full room, so he asks whether headcount drives usage under both options.

The billing table in the Zoom plugin's minutes-calculation guide (`anthropics/knowledge-work-plugins` repository) says the two SDKs differ:

| SDK | Billing unit | Calculation |
|---|---|---|
| Video SDK | Participant-minutes | Sum of each participant's session duration |
| Meeting SDK | Host minutes | Based on meeting duration, not participant count |

According to that table, Zoom Meeting SDK is billed in host minutes, which depend on how long the meeting runs, whatever the number of attendees. Zoom Video SDK usage grows with each attendee: the guide counts a 30-minute session with 4 participants as 120 participant-minutes. His comparison needs meeting length for Meeting SDK and per-person time for Video SDK.